**A 19-character sentence with a range of 20**

"The grass is green." has 19 characters, yet the Claude API cites it as running from 0 to an exclusive end of 20 when it opens the plain text document "The grass is green. The sky is blue." The extra character is the space after the period, which is returned as part of the quote: "The grass is green. ". The second sentence then covers 20 to 36. An equality check against a trimmed sentence would fail here, so code should allow for trailing whitespace in the `cited_text` of `char_location` citations.